**Worked example: a migration as Tessera AI describes it**

Suppose a company runs SAP, Oracle and Workday and wants to modernize. Tessera AI, an enterprise transformation platform powered by Claude, offers capabilities that line up with the questions such a company would face. The account below follows Tessera's own description on the Claude Marketplace.

*What do we have?* The team first needs to see its systems. Tessera AI builds one living map across all three products, and others too, that takes in code, configuration, master data and transactions.

*What should change?* Next comes the choice of what to redesign. Tessera AI applies agentic process mining, meaning process analysis carried out by AI agents. Tessera says this shows where processes break and also proposes the redesign, where a report alone would stop at the findings.

*How does the data move?* For the transfer itself, the platform automates three jobs: mapping, cleansing and validation. Governance and audit trails are built in.

*Will the business keep running?* The cutover is the moment of switching from the old system to the new one. According to Tessera, its agents remediate custom code and integrations so that mission-critical functions survive that switch.

*Whose methods apply?* If the company already has templates and best practices, it can bring them as its own playbook. These guide every agent, and the work happens in an instance isolated to that company.